**Got a 400 from the Claude API after raising effort to the top level. The model supports effort. What gives?**

Look at the `thinking` setting in the same request. Which effort levels a Claude model accepts depends on that setting, and some `thinking` configurations reject the top levels with a 400 error. A model's list of effort levels therefore doesn't tell you the whole story; the valid set belongs to the combination of model and `thinking` configuration. Before you build a sweep (a comparison of cost and quality across effort levels), look up the model's thinking and effort rules together and include only the levels allowed for what your code sends. Be careful about changing `thinking` to dodge the error, too: some current models also return a 400 for a disabled or budgeted `thinking` configuration.